**We're moving from kubeadm to GKE next quarter. Does the issuer we registered for Claude API federation carry over?**

Look it up again, because the OIDC issuer (the party that signs your workloads' tokens) depends on the Kubernetes setup. For Workload Identity Federation:

- Self-managed clusters (kubeadm, k3s, OpenShift, on-premise) use the cluster API server.
- AWS EKS, Google Cloud GKE and Azure AKS use a provider-managed issuer URL.
- Clusters running SPIRE use the SPIRE OIDC Discovery Provider rather than the cluster API server.
- Any other distribution or managed provider uses the issuer URL that the cluster reports, available from `kubectl get --raw /.well-known/openid-configuration | jq -r .issuer`.

On GKE you would register the provider-managed URL, and Anthropic's Google Cloud WIF guide shows where to find it.